**Q: We run Claude on Amazon Bedrock and on the Google-managed offering on Google Cloud. I assume we request Enterprise Frontier Safeguards for both from the same place?**

No, each of those platforms has its own contact. Enterprise Frontier Safeguards (EFS) is the beta Zero Data Retention offering for eligible organizations that use Claude's most capable models, and the access route depends on where you run Claude.

For Claude Models on Google Cloud (Google managed), go to your Anthropic account team. For Amazon Bedrock, access comes through AWS. With both deployments, you will be working with your Anthropic account team for the Google-managed one and with AWS for the Bedrock one.